**"superseded by chunk X" in OpenShell**

A rejection reason reading "superseded by chunk X" appears when a narrower proposal has replaced a broader one in NVIDIA OpenShell. The narrower one is a refined L7 (application-layer) proposal covering an identical `(host, port, binary)`, and the gateway detects the match by structural overlap, so the agent sends no `supersedes_chunk_id` and cleans nothing up. The broader one was auto-drafted by the sandbox for the operator after a denial that could not be scoped to L7. OpenShell's policy advisor guide (v0.1.2) calls these broad L4 proposals "mechanistic" drafts.